Federal FLSA overtime is only part of the research for an overtime question, because certain states impose daily overtime and double-time rules with no federal counterpart. State-specific rules on daily OT, double-time and alternative workweeks have to be researched alongside the federal ones. Anthropic's anthropics/claude-for-legal repository gives Claude this direction in wage-hour-qa, a wage/hour and employment Q&A skill within the employment-legal plugin.